Tomba MCP Server, a plugin in the Claude marketplace for the Tomba email finder and verification API, lists eleven tools. In the order its listing gives them, they are:

```
domain_search
email_finder
email_verifier
email_enrichment
author_finder
linkedin_finder
phone_finder
phone_validator
email_count
similar_finder
technology_finder
```

Four of the names start with `email_`, two start with `phone_`, and six end in `_finder`.